**Collecting roles from message objects gives me an array of `nil`s**

*Ruby, just upgraded the Claude SDK. I map over the messages with bracket access like always.*

Call the method instead of indexing. In Ruby SDK v2, for API version `2026-10-21`, an instance built with `.new` returns `nil` for `message[:role]` and has no `:role` key in its `to_h`. `message.role` still returns the role. The step that selects the instances changes too, because `is_a?(Anthropic::MessageParam)` is now `false` while `grep` still matches:

```ruby
# Before
typed = messages.select { _1.is_a?(Anthropic::MessageParam) }
roles = typed.map { _1[:role] }

# After
typed = messages.grep(Anthropic::MessageParam)
roles = typed.map(&:role)
```